Everything behind a furniture retailer's assembly-instructions helper runs on Azure infrastructure, and the team would like model inference to run there too. Their design note lists Claude Opus 5.6 as the model.

Those two choices conflict. Claude in Microsoft Foundry offers two hosting options, Hosted on Azure and Hosted on Anthropic, and Claude Opus 5.6 (`claude-opus-5-6`) is hosted on Anthropic only. Inference for it runs on Anthropic infrastructure, where the deployment type is Global Standard.

The team can go either way. If Azure hosting or a US Data Zone deployment is needed, they should choose a Claude model that is hosted on Azure instead. If they keep Claude Opus 5.6, they should check its data retention requirement before deploying it.